**Which Agent Sandbox resources a cluster must serve for CMA**

A cluster serving just `sandboxes` and `sandboxtemplates` meets the API requirement of the direct path of `cma-dispatcher`, which has no warm pool to verify. The claim path, which provisions CMA sessions through SandboxClaims, asks for more: `sandboxes` under `agents.x-k8s.io/<version>`, plus `sandboxclaims`, `sandboxtemplates` and `sandboxwarmpools` under `extensions.agents.x-k8s.io/<version>`. Since its session pods are built from the pool's template, inspecting any other template would prove nothing, so the SandboxWarmPool's `sandboxTemplateRef` has to point at the inspected one. The dispatcher's preflight checks verify all of this.